If a developer's Claude-powered app went through six rounds of `/claude-api hillclimb` with part of the eval held in reserve, the reserved cases are not run against all six variants. They are run after the loop has finished, against the original baseline and the winning version and nothing else. This arrangement applies when the eval cases were divided with the optional three-way split, and the reserved cases are called the held-back test slice.